`Vertex\Client`, the Google Vertex AI client in the Anthropic PHP SDK, has a private constructor, so `new` cannot be used on it. Instances come from the static method `fromEnvironment`, shown here with the named arguments `region` and `projectId`:

```php
use Anthropic\Vertex;

$client = Vertex\Client::fromEnvironment(
    region: 'global',
    projectId: 'my-project-id',
);
```

The client also needs the `google/auth` package, added with `composer require google/auth`.